**Q: Staring at an empty `SKILL.md` and I have no idea what belongs in it. How do people figure out the content of an Agent Skill?**

Close the empty file and do the task first. Work through a real problem with a Claude instance (call it Claude A, the one that will help write the Skill) using normal prompting and no Skill at all. Along the way you'll naturally supply context, explain your preferences and share procedural knowledge. Pay particular attention to anything you provide repeatedly. When the task is finished, identify which of that context would help with similar future tasks: that is the reusable pattern. After a BigQuery analysis, it might be table names, field definitions, common query patterns and filtering rules such as "always exclude test accounts."